**Q: My bot only needs to join a session and listen. What does the Zoom plugin's Linux example do about all the other delegate methods, like live streaming and camera control?**

It overrides them with empty bodies. The `BotDelegate` class in the Zoom plugin's Linux Video SDK session-join example (anthropics/knowledge-work-plugins) subclasses `IZoomVideoSDKDelegate` and puts the remaining methods under the comment "Minimal stubs for required callbacks". A stub here is an override that does nothing:

```cpp
virtual void onHostAskUnmute() override {}
virtual void onCameraControlRequestResult(IZoomVideoSDKUser*, bool) override {}
virtual void onInviteByPhoneStatus(PhoneStatus, PhoneFailedReason) override {}
```

The `override {}` stubs cover sharing, live streaming, cloud recording, chat, the command channel, live transcription, phone invites, camera control, proxy, SSL certificate, multi-camera, network status and canvas subscription failures.